**Promptable offerings and customers who aren't eligible**

A promptable offering on Claude Platform, where your own customers (end customers) send Claude open-ended instructions and get open-ended output, can provide Enterprise Frontier Safeguards (EFS) or zero data retention (ZDR, on certain models) only to eligible end customers. The others don't have to be turned away. You can still serve them with standard data retention and human review.